Every customer review on a camping-gear store gets a rating record, which the developer obtained by obliging the model to call one particular function. On Claude Opus 5.5 the nightly batch fails with 400 `tool_choice: type "tool" and "any" are not supported for this model.`

Forced tool use, meaning `tool_choice: {type: "any"}` or `{type: "tool", name: ...}`, is rejected on Claude Fable 5.2, Claude Fable 5.1, Claude Mythos 5.2, Claude Mythos 5.1, Claude Opus 5.6, Claude Opus 5.5, Claude Sonnet 5.6 and Claude Sonnet 5.5. The 400 also occurs on `count_tokens` and in Batches.

One replacement is automatic tool choice plus an instruction in the prompt to call the rating tool:

```json
{
  "tool_choice": {"type": "auto"}
}
```

Setting `strict: true` gives schema-valid arguments. Structured outputs are the other option.